### Un-archive after the all-clear?

*My plan: archive the compromised MCP tunnel now, restore it once the investigation clears, and keep our connector URLs. Any catch in Claude Enterprise?*

The restore step doesn't exist. Archiving a Claude Enterprise MCP tunnel is permanent, whatever the investigation finds later.

Your connector URLs don't survive either. After archiving, your organization adds its connectors again, and they have new URLs. Write the recovery plan around a replacement tunnel and re-added connectors, since the compromise response shuts the old tunnel down and replaces it. An Owner performs the archive from **Organization settings > Tunnels** and should know about the permanence before selecting **Archive**.